# Runbook review: logging out of Claude when Claude Code runs in CI

A developer signs in to Claude Code with a Claude account and also has a token created with `setup-token` for continuous integration (CI). This draft runbook entry came up for review:

> To log out of Claude Code, log out of all active sessions in Settings > Account on claude.ai. CI is unaffected. This also revokes your API keys. You can then keep working in the browser as usual.

**Comment 1: the action is broader than the goal.** Logging out of all active sessions does log you out of Claude Code, but it signs the account out across all devices too. When the aim is to leave Claude Code and stay signed in everywhere else, remove the Claude Code authorization token instead.

**Comment 2: "CI is unaffected" is wrong.** The full logout covers Claude Code including tokens created with `setup-token` for CI. The runbook should warn about this before anyone clicks "Log Out".

**Comment 3: the API key sentence is wrong as well.** Logging out of all active Claude sessions doesn't affect API keys, so the entry shouldn't present the logout as a way to revoke them.

**Comment 4: the browser doesn't stay logged in.** After a full logout, you have to authenticate again on any device to regain access to the account. Add the two methods: Google login, or a login link sent to your email address.